A multi-agent architecture, according to Anthropic's guide "Building Effective AI Agents," has multiple agents with specialized capabilities working toward common goals. It might involve orchestrators delegating to specialists, or hierarchical structures where senior agents manage subagents. Communication happens directly between agents or through shared memory and message queues. The guide adds that Agent Skills, modular packages of specialized knowledge, workflows and tool integrations, can be strategically distributed across agents to create deep specialization.